**Reference card: Claude vision by platform**

Vision, the feature that lets Claude take images as input, has stable status on every platform below. The platforms differ in which image sources they accept. An image source is the part of an `image` content block that supplies the picture: base64 data in the request, a URL, or a Files API `file_id`.

| Platform | Status | Platform-specific notes |
|---|---|---|
| Claude API | stable | none |
| Claude Platform on AWS | stable | none |
| Microsoft Foundry | stable | none |
| Claude Models on Google Cloud (Anthropic managed) | stable | none |
| Claude Models on Google Cloud (Google managed) | stable | base64 only; lower request size limit than the Claude API |
| Amazon Bedrock | stable | base64 only; 5 MB per image; lower total request size |
| Amazon Bedrock (bedrock-runtime) | stable | base64 only; 5 MB per image; lower total request size |

**Reading the table.** The cloud vendor's name is not enough to determine the rules. On Google Cloud, the Google managed offering is restricted to base64, while the Anthropic managed offering has no such note. Similarly, both Bedrock entries are restricted, and Claude Platform on AWS is listed without notes.

**The 5 MB figure.** Bedrock's per-image cap is measured on the base64-encoded image, so the encoded size is the one to check.

**The common denominator.** Base64 is the single source type that all seven platforms accept. With `image1_data` holding the base64 string, the block is:

```python
{
    "type": "image",
    "source": {
        "type": "base64",
        "media_type": "image/png",
        "data": image1_data,
    },
}
```